**What exactly has to be true for a Legacy ZDR workspace to use the Cyber Verification Program? A checklist would help.**

It depends on a data retention exemption, which is Anthropic's authorization to use Claude Fable or Claude Mythos models under Legacy ZDR. Check these points:

* Anthropic made the exemption available to your organization before December 15, 2026.
* The exemption covers the Cyber Verification Program. Your Anthropic account team can tell you whether it does.
* You're using the program for internal use.

One limit remains even then. At this time, for the program, the exemption doesn't cover requests that a third-party product sends from its vendor's account. Without a covering exemption, the workspace gets no program access, and its requests get standard cyber safeguards.